**The gateway receives a Bedrock API key instead of its own token**

Consider Claude Code routed to Amazon Bedrock through an organization's LLM gateway, the proxy between Claude Code and the provider, where the gateway issues its own credential. The `Authorization` header can arrive carrying an Amazon Bedrock API key rather than the gateway token, even though `CLAUDE_CODE_SKIP_BEDROCK_AUTH` is set to turn off signing with cloud credentials. That substitution happens whenever the Bedrock API key variable has a value. The variable to keep unset in this setup is `AWS_BEARER_TOKEN_BEDROCK`.